**Does a cancelled self-hosted worker skip all its memory cleanup, or only part?**

Only one step. When a self-hosted Claude Managed Agents session ends normally, the SDK's `EnvironmentWorker` does three things for the attached memory stores: it runs a final sync, it flushes pending uploads for up to 30 s, and it removes the store directories under `/mnt/memory/`.

Cancel the worker mid-session and the final sync is dropped, while the rest still happens. Files the agent changed get uploaded and the directories get removed. Cancellation is different from a kill: a killed worker runs no teardown at all. Because the worker installs no signal handlers, a SIGTERM counts as cancellation only if your application maps it that way.